**Reading user ID and period errors when setting a Claude Enterprise spend limit**

Three 400 messages point to problems in a request that sets a member's limit. "scope.user_id: malformed" means the ID is badly formed, "scope.user_id: not a member of this organization" means the user doesn't belong to the organization, and "period: not yet supported" means a period other than `"monthly"` was sent. They come from `POST /v1/organizations/spend_limits` in the Claude Enterprise Admin API (public beta, Enterprise plans, usage credits enabled). That endpoint requires `amount` and a `scope` shaped as `{ "type": "user", "user_id": "user_..." }`; leaving out `period` gives `"monthly"`.